Halfway through a job, an event planner types "book the smaller hall instead" into a venue-sourcing agent built on the Claude Messages API with Claude Sonnet 5.5. The developer's code forwards that line as a mid-conversation system message (a `role: "system"` entry inside `messages`) directly after the availability-check results. Sometimes Claude carries on with the large hall as if nothing arrived.

The cause is a safety behavior. Claude Sonnet 5.5 and Claude Haiku 5.5 are trained to resist prompt injection, meaning instructions smuggled in through tool results. Because of that training, these two models might treat a system message placed right after a tool result as untrusted text and ignore it.

On these models, the planner's words belong in a `text` block after the last `tool_result` block, inside the same `user` message that delivers the results.